Prompt caching is an optimization feature of the Claude API for applications that send the same content to Claude again and again. It stores that content in a cache so that later requests can read it back, which makes those requests both faster and cheaper. The benefit has one firm condition: the repeated content must be identical from one request to the next. Many applications repeat identical content extremely frequently.